A list of bids that an organization declined becomes a list of targets when it is reviewed once a year. Solicitations come around again, and the reason for an earlier refusal can disappear as past performance builds, a certification is issued or bonding capacity increases. For that to work, each no-bid has to be logged in the pipeline along with why it was declined. The go/no-go reference of the grant-rfp-writer skill in Anthropic's Small Business plugin rates this yearly reviewed list as the skill's most useful output over time.